# Troubleshooting: `invalid_client` or `invalid_request` during MCP authorization

**Applies to:** Model Context Protocol (MCP) authorization, version 2026-07-28, when the client registers with a Client ID Metadata Document (a JSON document whose HTTPS URL is the client's `client_id`).

**Symptom.** The user signs in at the authorization server, and instead of a consent page an error response appears with `error=invalid_client` or `error=invalid_request`.

**What happened.** In this flow, those errors are what the authorization server returns to the user when validation of the metadata fails. The client had sent an authorization request with its metadata URL as `client_id` and a `redirect_uri`. After authenticating the user, the server recognized the URL format, issued a GET request for the document and validated the result.

**Checks to repeat by hand.**

1. Fetch the URL that the client sends as `client_id`, and confirm that the `client_id` in the returned JSON matches it exactly.
2. Confirm that the request's `redirect_uri` appears in `redirect_uris`.
3. Confirm that the structure is valid, with `client_id`, `client_name` and `redirect_uris` all present.
4. Find out whether the authorization server applies a trust policy. This check is optional for servers, and one that uses it validates that the domain is allowed.

**If the error persists after a fix.** Authorization servers SHOULD cache metadata while respecting HTTP cache headers, so look at the cache headers served with the document.

**For server operators.** Fetching the document upon seeing a URL-formatted `client_id` is a SHOULD, as is following the security considerations in Section 6 of the Client ID Metadata Document draft and in MCP's Client ID Metadata Document Security guidance.